**Alerts for people who multitask while Claude Code works**

A user who switches to other work can miss a permission prompt or fail to notice that Claude is ready for input. An alert such as a sound or desktop notification addresses this, and Claude Code can produce one with Notification hooks, which run commands when it sends a notification. That pairing, a multitasking workflow matched to Notification hooks for alerts, is an entry in the detection-to-recommendation quick reference of the claude-code-setup plugin's claude-automation-recommender skill.